`local_auth_broker_fallback` is an event in the log file of the local Microsoft 365 connector in Claude Desktop on 3P. The connector writes it when sign-in falls back from the OS identity broker to the system browser, which can happen with `microsoftAuthBroker` at `auto`. A user who cancels the broker dialog does not cause the fallback.